A client planning a home purchase asks her advisor when she can get money out of a real estate fund. The advisor checks the platform and finds no field with the answer.

The `/alts-brief` skill in Anthropic's Claude for Financial Advisors plugin expects this. It notes that lockup and liquidity terms (the lockup end date, redemption windows or gates, or "committed capital, no redemption" for drawdown funds) usually live in a fund's own documents rather than in a platform field. Claude expects to take them from the firm's document store, an uploaded statement or the advisor, and never assumes a standard lockup for a structure. Missing terms get one of two marks. A cell reads "not available", with the platform's own words, when a read answered without the terms. It reads "— pending [source]" when nothing has answered yet or an error blocked the read.